**Q: I rewrote a classifier's `prompt.md` and merged it. What happens to open pull requests that Claude Approvals already judged with the old prompt?**

Their checks stay as they are at first. In Claude Approvals (public beta for Team and Enterprise plans), an edit to a custom classifier's `def.yml` or `prompt.md` counts once it's on the default branch, and a changed definition ends the classifier's earlier answers.

That takes effect one pull request at a time. An open pull request keeps its check until its next evaluation, such as a push or a rerun of the check. That evaluation drops the earlier answer, and the classifier can run again under the new definition. To ask for a rerun, comment `@claude approvals rerun` on the pull request.